Last spring, freelance photographer Noor budgeted a trip from an old guidebook and found higher hotel prices and a museum with changed hours. Now she wants Claude's help choosing between Reykjavik and Dubrovnik, and she worries that its answers could be just as stale.

Web Search in the Claude app addresses that worry. With it enabled, Claude researches current information from multiple sources instead of relying on older training data. Travel information changes constantly: prices fluctuate, attractions update their hours and conditions vary. The difference matters especially for costs, seasonal weather, recent reviews and travel advisories. Noor toggles Web Search on in the chat bar before she starts, then asks for those four things for both cities. The new Claude experience has no web search toggle, and Claude searches the web there when it helps.